Someone who receives a Zoom build plan from Claude under this skill should find a summary of the architecture first, then a list of the Zoom products and APIs the integration needs. A checklist for auth and scopes and the delivery phases follow, and the final item covers risks, open questions, and the action to take immediately. These five items make up the Output list of plan-zoom-integration in the partner-built Zoom plugin, part of Anthropic's knowledge-work-plugins GitHub repository.